An expedition outfitter's itinerary agent uses server tools on the Claude API, and its developer wants one rule for resending refused requests to a second model while keeping the credit for cached input. Fallback credit (beta, header `fallback-credit-2026-07-01`) has two retry forms: resend the original body with the refusal's token, or append the refusal's assistant content and continue the partial response.

Whether server tools ran decides the form. If they ran before the refusal, only continuing redeems the token, and the API says so:

```text
fallback_credit_token: this token must be redeemed by continuing the partial response (append the assistant content from the refusal)
```

One combination has no working form. When server tools ran and the request also set an output format or forced a tool, both retries are rejected. Discard the token. A retry without it runs and bills those tools again.